"Will the backup answer cost us the premium rate?" asks the developer of a locksmith-training app, whose backup models are listed by name only.

The app uses server-side fallback on the Claude API, where another model attempts a request after a refusal. When a fallback entry has no `speed` field, the attempt runs and is billed at fast speed only if three things are true together:

1. The request itself sets `speed: "fast"`.
2. You have fast mode on that fallback model.
3. That model's fast mode rate limit has not been reached.

If any one fails, the attempt runs at standard speed. The same entry can therefore be fast on one call and standard on the next, as the limit fills up. To fix the outcome, the developer can put `"speed": "standard"` on the entry, which overrides this behavior.